Running an identical input on two versions of a codebase, the one in the pull request and the one that came before it, is how bugs are hunted in one of the Claude Agent SDK recipes. A single agent is given both copies for this job. It is the bug hunting agent of the `pr_review_crew` recipe in anthropics/claude-cookbooks.